**Q: Is there anything in the Claude marketplace for evaluating LLM apps with DeepEval?**

Yes. The Claude marketplace lists a plugin named DeepEval at claude.com/marketplace/plugins/deepeval, and the page has an "Add to Claude" link. The listing describes the plugin as "Skills for adding DeepEval evaluations, tracing, datasets, Confident AI reports, and iterative improvement loops to AI applications." That description names five things the plugin helps add to an AI application: evaluations, tracing, datasets, reports from Confident AI, and loops in which the application is improved step by step. The plugin delivers this help as a set of skills, each with a description of the kind of user request that should trigger it.